**Why a medical text scores 0.34 for software**

Words can carry connotations from another field, and an embedding can reflect that. A medical research passage that calls XDR-47 a "bug" picks up 0.34 for software engineering beside its 0.97 for medicine. A software passage about "infection vectors" in distributed systems picks up 0.30 for medicine beside its 0.97 for software. These pairs, [0.97, 0.34] and [0.30, 0.97], come from a teaching device: the imaginary two-number embedding model in Claude Academy's walkthrough of RAG (retrieval-augmented generation).